An engineering director's teams keep all their code on a GitLab server that the company runs itself. He wants to hand internal plugins to staff in Claude without copying anything to GitHub, and he hopes developers can also open those repositories in Claude Code cloud sessions.

The first goal is supported. A plugin marketplace, which owners of Claude Team and Enterprise plans use to distribute plugins across their organization, can sync from a repository on gitlab.com or on a self-managed GitLab instance. Cowork and Skills must both be enabled for the organization.

Two limits shape his planning. GitLab support is in beta, and it applies to plugin marketplace sync only. Claude Code cloud sessions don't support GitLab repositories yet, so connecting GitLab for the marketplace doesn't make those repositories usable there.